When one skill writes a data file and other skills read it, the producer and the consumer could each invent a different shape. The claude-for-manufacturing plugin in anthropics/claude-plugins-official prevents this by naming the tabs and columns in a shared document. The producer is `data-consolidate`. The readers are all data-dependent skills, which treat the file as their default input but not their only one, and `custom-connector` maps onto it. The file appears at step 2 of chain 1 (RFQ to quote) and step 1 of chain 3 (Morning plant pulse). The document is the consolidated dataset contract, version 6.